Greenhouse climate schedules at a plant nursery live in a desktop control panel, so an agent changes them by looking at the screen and clicking. After a move to Claude Opus 5.5 on the Claude API, the first request fails with a 400:

```
'claude-opus-5-5' does not support tool types: computer_20251124.
```

The message continues with `Did you mean one of` and lists the tool types that the model accepts. Claude Opus 5.5 does not take the `computer_20251124` tool on the Claude API. Its computer-control tool is `computer_toolset_20260801`:

```json
{
  "model": "claude-opus-5-5",
  "tools": [{"type": "computer_toolset_20260801"}]
}
```

Swapping the type string is only part of the edit. The new entry carries no `name` and no display size, so the developer removes those fields, and the request needs no beta header for this tool.